`inference_geo`, the field in an agent's `model` object that pins inference to `"us"` or `"global"`, works only with models that support it. In Claude Managed Agents (beta), setting the field on an agent whose model lacks that support makes the API return a 400 error. Confirm that the model named in `id` supports the field before adding a pin to the configuration.